"Specificity and species cross-reactivity", section 3 of the dossier template in Anthropic's binder-gauntlet skill, reports every binder design against every protein in the panel, giving the confidence and whether a pose forms at all. Scores in paralog and off-target rows should be low. Ortholog rows are reported as predicted cross-reactivity, which is wanted or not depending on the use case. The template requires a statement that co-folding confidence separates on-target from off-target only roughly.